**Re-adding a member to a Claude Team or Enterprise organization**

Re-adding a member means adding a previously removed person back to the same Claude Team or Enterprise organization with the same email address. Doing so restores the member's previous chats. It does not restore their previous projects or the chats associated with those projects, and this includes private projects that the member created.